Pause is the reversible lifecycle operation on a Claude Managed Agents (beta) scheduled deployment, an agent that runs on a recurring cron schedule. From the call onward, scheduled triggers are suppressed, and the deployment shows `paused_reason: {"type": "manual"}`. The call does not interrupt sessions that are already running. It also does not block manual runs, which stay permitted for as long as the deployment is paused. In the Python SDK:

```python
client.beta.deployments.pause(deployment.id)
```